Marta returns from leave to find that a colleague started setting up Claude for on-call and left no notes on how far they got. In Anthropic's oncall-kit, the `oncall-setup` skill has Claude work out the current phase from what exists on disk:

| If | Phase |
|---|---|
| No `STACK.md` | 0 — Discover |
| `STACK.md` exists, no draft references | 1 — Mine |
| Drafts exist, `ONCALL.md` has unfilled `{{...}}` policy blanks | 2 — Interview |
| `ONCALL.md` complete, no `eval/replay-results.md` | 3 — Validate |
| Replay passed, routines not yet installed | 4 — Install |

`STACK.md` maps capabilities to connected tools, and the references are the triage playbooks. If Marta's repo holds drafts and an `ONCALL.md` that still has blanks, the skill places Claude in Phase 2, the interview about policy.